On a Sunday afternoon, a physics graduate student copies an example from an Anthropic repository on GitHub, follows its steps and gets an error. He wonders whether someone is obliged to fix it for him.

The repository is anthropics/claude-code-playground, a collection of Claude Code setups, skills and demos, and its README answers the question. Entries are provided as-is, with no support and no guarantee that they still work. The Anthropic DevRel team maintains the repository, but examples may break as three things change: Claude Code, the Claude API and the models.

An error in an entry is therefore a possibility that the README warns about in advance. The student has no promised support to call on, and he should not assume that any entry still works as it did when it was written.